A capacity planner asks for a month of hourly usage, split by person, product and model, for a long list of staff, all in one call. It fails, and his variations fail in different ways.

The Claude for Government Analytics API (beta) signals an oversized query with one of three errors. A 400 `query_too_large` calls for a shorter range. A 504 `query_timeout` calls for a shorter range or fewer `group_by[]` fields. A 414 means the URL is over 8 KiB or has more than 256 query parameters, so he sends fewer values, spread over several requests.

He breaks the month into shorter ranges and divides his `actor_ids[]` list across calls. When a mistyped path returns 404 `no such Analytics API endpoint`, he corrects it to end in `/usage` or `/cost`.